The `claude_agent_sdk/hosting` directory in Anthropic's claude-cookbooks repository on GitHub deploys the research agent from the notebook `00_The_one_liner_research_agent.ipynb`. It does so through three tiers: local Docker, Modal and Kubernetes. Tier 1, called Local Docker, runs the shared container image on a local machine. The agent, the container image and the HTTP interface are identical in all three tiers, and only the operational machinery around the container changes from one tier to the next.